# Choosing how to read response headers in the Anthropic TypeScript SDK

Most methods in the Anthropic TypeScript SDK return an `APIPromise`, a promise with extra methods that expose the raw `Response` from `fetch()`. The right method depends on what you need and on which call you made.

**You want to handle the body yourself.** Use `.asResponse()`. It returns once the headers of a successful response have arrived and leaves the body unread, which fits custom parsing or your own streaming logic.

**You want headers plus the parsed result.** Use `.withResponse()`. It reads and parses the body first, then hands back both pieces:

```typescript
const { data: message, response: raw } = await client.messages
  .create({
    max_tokens: 1024,
    messages: [{ role: "user", content: "Hello, Claude" }],
    model: "claude-opus-5-6"
  })
  .withResponse();
console.log(raw.headers.get("X-My-Header"));
console.log(message.content);
```

**The request uses `stream: true` or downloads a file.** `.withResponse()` still applies, but it doesn't consume the body. In these two cases `data` holds the unread stream or the unread `Response`.

**You called `client.messages.stream()`.** This helper doesn't return an `APIPromise`, so `.asResponse()` is unavailable. The stream object has its own `.withResponse()`, and that is how its headers are read.

**You called `client.beta.messages.toolRunner()`.** This beta helper isn't an `APIPromise` either. SDK middleware is the route to its response headers.

**The API returns an error status.** Neither `.asResponse()` nor `.withResponse()` resolves with the failing response. Both throw an `APIError`, whose `status` and `headers` properties carry the response's status and headers, for example `err.headers?.get("retry-after")`.